**Q: If we hook Claude up to our firm's systems, can it see everything, or just what I can see?**

For connectors that each person signs in to, it sees just what you can see. Anthropic's guide "The AI investment firm" describes the rule as access following existing permissions. A connector links Claude to one of the firm's systems, and when you sign in to it yourself, it uses the permissions you already have, so Claude reaches only what you can reach.

Agents have their own limit. The guide says each agent gets only the access its task needs, and that access is set by team and business unit.